**`upstream.tls.ca_file` and `upstream.tls.include_system_cas`**

These two proxy fields, in MCP tunnels on Claude Platform (research preview), determine what the proxy trusts when it validates an upstream server's TLS certificate. `upstream.tls.ca_file` is a certificate authority (CA) bundle for that validation and has no default value. `upstream.tls.include_system_cas` makes the proxy also trust the system CA bundle and defaults to `false`. At least one of them must be set for `https://` upstream routes, or the proxy has no trust anchor for the upstream certificate.